Enterprise-only endpoints give Claude Enterprise (claude.ai) organizations four extra capabilities: reading and writing groups and group members, reading custom roles, spend limits, and the Claude Enterprise Analytics API. These organizations also have members, invites, and the beta usage and cost analytics. Every one of these calls uses a scoped key that the primary owner creates in claude.ai, not an `sk-ant-admin` key. Current SDK releases place the endpoints under `client.beta.organization`, with accessors such as `.rbac_groups`, `.rbac_roles`, `.spend_limits` and `.analytics`.